The `headers` property is how a publisher of a remote Model Context Protocol (MCP) server tells MCP clients which HTTP headers to send. It is added to the `remotes` entry in `server.json`, the file that describes a server in the MCP Registry. The Registry is in preview, so breaking changes or data resets may occur before general availability.

```json
"remotes": [
  {
    "type": "streamable-http",
    "url": "https://analytics.example.com/mcp",
    "headers": [
      {
        "name": "X-API-Key",
        "description": "API key for authentication",
        "isRequired": true,
        "isSecret": true
      }
    ]
  }
]
```